No model runs in a Claude Code mod test, so a streamed model reply has to be faked in two parts: the pieces that arrive one by one, and the final result for the request as a whole. A TypeScript `async function*` covers both, yielding pieces such as `{ kind: 'text', index: 0, text: 'ok' }` and returning the result. Register that generator with the test kit's `on` as the stub for `turn.step`:

```typescript
on('turn.step', async function* ($, e) {
  yield { kind: 'text', index: 0, text: 'ok' }
  return {
    turnId: e.turnId, index: e.index, answer: 'ok',
    toolUses: [], stopReason: 'end_turn', usage: null,
  }
})
```